**Key 2 answers No on two-choice permission cards**

Key 2 means No on some permission cards in Claude Code's VS Code extension, a change made in version 2.1.331. The cards in question are reduced to only Yes and No. Two conditions must both hold for this to happen: the card is one that would offer an allow rule, and `allowManagedPermissionRulesOnly` is set.